**Fixing a critical vulnerability while the MCP specification is frozen**

A critical security flaw found during a Model Context Protocol (MCP) specification freeze can still be corrected, provided the fix passes a vote of the full Core Maintainer group, review by implementers, and relevant validation. While an embargo holds, vulnerability details must stay out of the public review queue and release notes so that coordinated disclosure is preserved. This is the emergency process of SEP-3398, accepted 2026-10-14, a process proposal that itself leaves attack surface, authentication behavior and user-data handling unchanged.